# Claude Opus 5.6 and Claude Sonnet 5.6: questions on preserved thinking

These answers cover how the Claude API treats replayed `thinking` blocks for the two 5.6 models. Their prefix-check, account-binding and reading rules are documented but have not yet been observed directly.

**Do they check for edited history?**
Yes, and on every account. The prefix check, which confirms that the conversation ahead of a thinking block is unchanged, is enforced universally on Claude Opus 5.6 and Claude Sonnet 5.6, as it is on Claude Fable 5.2 and Claude Mythos 5.2.

**Whose thinking can they reuse?**
Both accept blocks from Claude Opus 5.5, Claude Sonnet 5.5, Claude Haiku 5.5, Claude Opus 5 and earlier Opus, Sonnet and Haiku models. Claude Opus 5.6 has a longer list, adding Claude Sonnet 5.6, Claude Fable 5.2 and Claude Mythos 5.2.

**Which switches away from them keep the reasoning?**
Only Claude Sonnet 5.6 to Claude Opus 5.6. The reverse direction, and a move to any other model, loses the 5.6 model's reasoning for that request while the request itself goes through.

**Can a second account replay their blocks?**
The blocks work only in the account that produced them or in a linked account. Claude Haiku 5.5, Claude Fable 5.2 and Claude Mythos 5.2 share that rule, and for those three a block sent from elsewhere is dropped as `organization_binding_mismatch`.

**Can a block disappear for another account-related reason?**
It can. If another account produced the block and has since lost its good standing, the API may leave it out, and the call still succeeds without that reasoning. Besides the 5.6 pair, this applies to requests to Claude Fable and Claude Mythos models, Claude Opus 5, Claude Opus 5.5, Claude Sonnet 5.5 and Claude Haiku 5.5. No history edit is involved, so history fixes have no effect.